An orchestra's librarian app builds file locations by joining a composer and a piece, which yields strings such as `brahms/symphony2/bowings.txt`. The developer wants an agent to compare rehearsal notes and wonders whether those strings can be reused as sandbox locations, and whether the folders must exist first.

Claude Managed Agents (beta) takes a file's location from `mount_path`, a field on each file entry in the `resources` array passed at session creation. Paths there should be absolute, so each string needs a `/` at the front. Missing parent directories get created automatically, with no setup step. In Python:

```python
resources = [
    {
        "type": "file",
        "file_id": "file_abc123",
        "mount_path": "/brahms/symphony2/bowings.txt",
    },
]
```

The leading slash does not reach the sandbox's filesystem root, because the path is rooted under the uploads directory. The notes land at `/mnt/session/uploads/brahms/symphony2/bowings.txt`.